A craft brewery's batch-tracking tools use a certificate signed in-house, and its developer runs self-hosted Claude Managed Agents with Docker Compose. The server must be given the authority's certificate before the host of this Model Context Protocol (MCP) server, the service that supplies agent tools, is allowed.

If `.env` already sets `SSL_CERT_FILE`, he adds the certificate to the file it names. Otherwise:

1. Put `ca.pem` beside `docker-compose.yml` and run `chmod go+r ca.pem`.
2. Uncomment the mount to `/etc/cma-server/ca.pem` in `docker-compose.yml`. If the `cma-server` service has its own `volumes:` list, add the mount there too.
3. Set `SSL_CERT_FILE=/etc/cma-server/ca.pem` in `.env`.
4. Recreate the container from a terminal with no `ANTHROPIC_`, `CMA_`, `SSL_CERT_`, or proxy variables set, using the same `COMPOSE_FILE` value or `-f` options that started the stack:

```bash
docker compose up -d --force-recreate cma-server
```